Kwame, a freelance web developer, wants a miniature trend line next to each client's name in his income spreadsheet, plus cells that change appearance according to their values and charts with polished styling. He is about to ask Claude for the file and wants to word the request so that these extras work.

Certain advanced features require Claude to use software packages, which act like specialized tool kits. For spreadsheet files, the one to mention is xlsxwriter, a Python package. Naming it in the prompt enables sparklines (small inline trend charts), advanced conditional formatting and sophisticated chart styling.

Kwame uploads his invoices, describes the dashboard, and ends with: "You may need to write a Python script using xlsxwriter to get the sparklines and advanced features working." He then downloads and opens the finished file to see them.